Claude for Excel is tied to the user's existing Claude account. Use of the add-in is associated with that account and is subject to the same usage limits. The add-in is generally available to Pro, Max, Team, and Enterprise plans, and a user who installs it individually signs in from Excel with a Claude account.